**We call Claude through the API and also through Amazon Bedrock. Can we turn on Inference hooks for that traffic, and who would set it up?**

Neither kind of traffic qualifies. Inference hooks, which send governed prompts to an organization's AI security server for an allow or deny verdict, are a Claude Enterprise feature. Claude Platform organizations, meaning API access through the Platform, are out of scope. The feature also isn't offered on Amazon Bedrock or Google Cloud.

Inside a Claude Enterprise organization, configuring Inference hooks takes the `organization:manage` permission in claude.ai. Only two roles hold it: Owner and Primary owner. Anyone in another role needs one of those people to do the configuration.